**"Anyone with the link" in Claude Docs**

"Anyone with the link" is a Claude Docs sharing option, available where the plan and organization settings allow it, that gives link holders view-only access. Whether they must sign in depends on the doc's age. Most docs created after 4 PM PT on December 14, 2026 open without signing in and without a Claude account, while older docs need sign-in. A reader who isn't signed in gets a reduced view, with no comments, charts, diagrams, or some other parts of the doc.